**Environment variables for an MCP server's API key**

An environment variable is the place to keep a key when the API behind an MCP server needs one. The server reads the variable and uses the key to call the API on behalf of the tools it gives Claude. Three locations should be avoided because a key can leak from them: committed code, a URL and a log. For a room booking server, that means the booking API's key, if it has one, stays out of the committed `server.py` file.